An admin who needs a new LeanData pool, a copy of an existing one, or the deletion of an old one can request it from Claude. Edits to a pool's settings, distribution, capping, membership rules or pool managers work the same way. Pool setup and changes of this kind are among the admin capabilities of the LeanData MCP, the plugin connecting Claude to LeanData.